Two initials taken from the business name identify the company in the header of each page that Anthropic's Small Business plugin renders; for Ridgeline Mechanical, the example business, they read "RM". The letters use the accent color token `--accent` over its tint, `--accent-soft`, and the display font token `--font-display`. Only the initials and token values vary, since the shape stays identical from page to page. In `small-business/shared/artifact-style.md` this two-letter monogram is the `.brand-mark` element.